A school-district announcements agent posts to Slack for each principal. It works after sign-in, then fails once the access token expires, because only that token was saved.

An `mcp_oauth` credential in a Claude Managed Agents vault (beta, header `managed-agents-2026-04-01`; a vault holds one end user's credentials) can be renewed for you. If `auth` includes a `refresh` block, Anthropic refreshes the access token when it expires. In Python:

```python
credential = client.beta.vaults.credentials.create(
    vault_id=vault.id,
    display_name="Alice's Slack",
    auth={
        "type": "mcp_oauth",
        "mcp_server_url": "https://mcp.slack.com/mcp",
        "access_token": "xoxp-...",
        "expires_at": "2099-12-31T23:59:59Z",
        "refresh": {
            "token_endpoint": "https://slack.com/api/oauth.v2.user.access",
            "client_id": "1234567890.0987654321",
            "scope": "channels:read chat:write",
            "refresh_token": "xoxe-1-...",
            "token_endpoint_auth": {
                "type": "client_secret_post",
                "client_secret": "abc123...",
            },
        },
    },
)
```

Check `refresh.token_endpoint` before submitting. It must be the token endpoint of the OAuth flow that issued the refresh token, since Anthropic sends every refresh request to that URL. The field can't be changed after the credential is created.